A manager at an expression core facility receives a list of small designed proteins and must decide which organism to grow them in before she books bench time.

The developability checks in Binder Gauntlet, the skill for designing and checking de novo miniprotein binders in the anthropics/life-sciences repository, supply a starting point. When a design is Cys-free (contains no cysteine), has no required glycosylation and is under 15 kDa, E. coli cytoplasmic expression is the default assumption. All three conditions belong to the rule. It is a default and no guarantee, so the checks also tell Claude to note anything about a design that argues for a different host. The manager can plan E. coli cytoplasmic expression for designs that meet the three conditions and read those notes to find the ones that need a separate discussion.